Omar, the founder of a small invoicing product, has two complaints competing for his one engineer. Nearly every customer grumbles mildly about a date picker, while a few accountants say that a failed export blocks their month-end close.

The synthesize-research skill, from the product-management plugin in Anthropic's anthropics/knowledge-work-plugins repository, has Claude build a priority matrix that sorts findings by frequency and impact:

- High frequency + high impact: top priority findings.
- Low frequency + high impact: important for specific segments.
- High frequency + low impact: quality-of-life improvements.
- Low frequency + low impact: note but deprioritize.

Under this scheme the date picker, common but mild, counts as a quality-of-life improvement. The failed export, rare but serious, is important for a specific segment, the accountants. Neither lands in the top priority cell, which requires a finding to be both frequent and high in impact.